Fallback with fast mode is the Claude Platform reference topic on how two features interact. Fallback lets another model take over a refused request, and fast mode concerns the speed at which a request runs. The topic states which speed a fallback attempt runs at. It also says what to set for each way of falling back.